For reviewing a pull request in a CI or other automated environment and having the review posted to GitHub, the anthropics/claude-cookbooks repository keeps a dedicated slash command. The caller supplies the pull request's number, which the command receives as `$ARGUMENTS`:

```
- `$ARGUMENTS`: The PR number to review
```

That command is `review-pr-ci`, and it is defined in the file `.claude/commands/review-pr-ci.md` within the repository.